A law school's clinic administrator handles nearly all of the program's software and is puzzled that one setup process insists a lawyer complete it. She asks the clinic's supervising solicitor why.

The explanation lies in the `cold-start-interview` skill of Anthropic's `legal-clinic` plugin, in the claude-for-legal repository. According to the skill, a clinic runs on a student practice rule that requires supervision by a licensed attorney, solicitor, barrister or other authorised legal professional in the clinic's jurisdiction. The decisions made during setup, namely the supervision model, the gating of consequential actions and the ethics preconditions, are that supervising attorney's call. The role question routes those decisions to the right person.

So the solicitor runs the interview and confirms the role. Claude then records it in the plugin config under `## Who's using this` as "Role: Supervising attorney", along with the solicitor's name and jurisdiction.